`{"injection_location": {"body": true}}` is the payload that enables body substitution on a Claude Managed Agents `environment_variable` vault credential created in the Console, where credentials are header-only by default. `POST` the credential with it when the service reads the key from the request body, such as a form or JSON field. Ticking body injection in the Console form achieves the same fix.

```json
{ "injection_location": { "body": true } }
```